**What's the "Exploring AI's Impact on Your Curriculum" exercise for, and do I really have to finish it in 10 minutes?**

You don't. Ten minutes is the estimated time, but it's only a reference, and you're encouraged to take your time so the conversation is meaningful. The exercise belongs to the lesson "AI's impact and your discipline" in Claude Academy's course on teaching AI Fluency. Its purpose is twofold: it helps an educator analyze systematically how AI affects their discipline, and it helps them articulate their own position on those effects. You do the work through a conversation with Claude, so let the discussion run as long as it stays useful.